`slack_grid_channel.slack`, found under `sources.instructions` and `sources.model` in the Anthropic Terraform provider's `anthropic_beta_claude_tag_slack_channel` resource for Claude Tag Slack channels, has two read-only strings. `channel_id` is Slack's identifier for the channel and starts with `C` or `G`; the reference page's example is `C0456EFGH`. `workspace_id` is Slack's identifier for the workspace the channel is in and starts with `T`, with `T0123ABCD` as the example.

```text
sources.instructions.slack_grid_channel.slack.channel_id
sources.instructions.slack_grid_channel.slack.workspace_id
sources.model.slack_grid_channel.slack.channel_id
sources.model.slack_grid_channel.slack.workspace_id
```